To foster thriving businesses and communities across the whole state, Maryland offers a free platform that centralizes three things for neighborhood development: data insights, funding resources, and support. That platform is Maryland Community Compass, and it belongs to the State of Maryland. People who work in Claude can find it among the listings in the Claude marketplace and add it to Claude from there.